**Q: Apart from the percentage figures, what results did Decagon report from building its support agents on Claude?**

Anthropic's case study on Decagon, a customer support software platform, listed two results without numbers attached. The first was higher customer satisfaction, which the case study attributed to Claude's ability to follow complex instructions and policies exactly. The second concerned Decagon's own operations: the company decreased its own customer support volume, and that freed up time and resources for growing its business. Both appear in the same list as Decagon's 70% reduction in over-inferencing rates.